**Why asking Claude Code is a poor first test of an MCP server**

When a developer connects a room booking MCP server to Claude Code and asks for a room, two things act on every request: Claude decides which tool to call and what inputs to send, and the server does the work. If the reply says no room is available, the developer must first learn which tool and inputs Claude used. Removing Claude from the test avoids that step. The developer chooses tool and inputs, sees the same result Claude would receive, and traces any wrong answer to the server. The MCP Inspector provides this test, and every tool should pass through it before Claude is connected.